The backend of the Simple Chat App, a Claude Agent SDK demo in the anthropics/claude-agent-sdk-demos repository, is built with Express + WebSocket. It runs on http://localhost:3001. The command `npm run dev` starts it along with the React frontend, which has a different port, 5173. The frontend address, not the backend one, is what a user opens in the browser.